Developers who should run `ant` CLI commands as themselves on a self-hosted Claude Managed Agents server can sign in with the identity provider that their organization configured for single sign-on. The work is divided evenly. Registering an application with the provider and listing it in the issuer entry (the provider's entry under `auth.issuers` in the settings file) fall to whoever administers the server. Logging in and directing `ant` to the server are tasks for every individual developer. This arrangement is the server's terminal login.